**Q: Once the new students have picked up their cases, what happens to last semester's handoff memos in the legal-clinic plugin? Do they get cleaned out?**

They are kept. In the legal-clinic plugin (Claude for Law School Clinics) in Anthropic's claude-for-legal repository, handoff memos, the per-case write-ups made at the end of a semester, stay on disk in the `handoffs/` directory. The plugin's documentation gives two reasons for retaining them. Historical handoffs are useful to the clinic as its own record of case transitions. They also help students who want to see how a case evolved across semesters.